Coding assistants appear among Claude Platform's examples of promptable offerings, one of the two classes (the other is non-promptable) assigned according to what a product's end customers can do. In the typical version, an end customer describes any feature, fix, or script, and the assistant responds with code and explanations. The example reflects how such a product usually works, so a developer whose coding tool behaves differently should classify it by what its own end customers can do.